**Do I have to enter prices before session budgets work on self-hosted Claude Managed Agents, or is there a default?**

There's a default. Session budgets use your server's prices, and those start out as Anthropic's list prices as of the release that you're running.

You need to set your own prices in two cases. The first is when you want a budget to count running time. The second is when you want to use a budget with your own model ID. If neither applies, the default prices are what your budgets use. When you enter a budget, remember that its amount is in cents, so "500" means $5.